`status.type` and `badge_issued_at` answer different questions about a Claude Academy enrollment, a member's course record that Claude Enterprise organizations without HIPAA readiness enabled read from the Admin API. The first equals `completed` when the member completed the course. The second tells whether and when the member got the course's badge. Don't infer completion from the badge: some courses have none, and badges can be deleted or revoked. In Python:

```python
client = anthropic.Anthropic()

for enrollment in client.organization.academy.enrollments.list(
    order_by="updated_at", order="asc", limit=1000
):
    if enrollment.status.type == "completed":
        print(enrollment.course_title, enrollment.badge_issued_at)
```